**`webhooks.create()` with encryption key events**

`client.beta.organization.webhooks.create()` in the Anthropic Python SDK adds an organization webhook endpoint (Claude API, beta). Listing `external_key.failed` and `external_key.recovered` in `enabled_events` subscribes it to encryption key events:

```python
import anthropic

client = anthropic.Anthropic()

endpoint = client.beta.organization.webhooks.create(
    url="https://example.com/anthropic-webhooks",
    name="Key events",
    enabled_events=["external_key.failed", "external_key.recovered"],
)
print(endpoint.id)
```

What comes back is the new endpoint with its fields, `id` among them, plus `signing_secret`.